**Avoiding SEC throttling when fetching filings**

The SEC may throttle or refuse requests that carry only a placeholder contact, and a placeholder is what the scripts of Anthropic's knowledge-wiki quickstart send when no contact has been configured. To satisfy SEC policy, the user supplies a name and an email address before running them, with `export EDGAR_USER_AGENT="your-name your-email"`. The quickstart, which lives in the anthropics/claude-quickstarts repository, treats the `EDGAR_USER_AGENT` variable as required in addition to the Anthropic credentials.